`io.modelcontextprotocol/clientCapabilities` is the key in `ctx.meta` where a Python MCP server (`mcp` 2.3.0) finds what a call from Claude declares about file transfers. The settings sit under `extensions`, then under the experimental extension's name, `io.modelcontextprotocol/files`. Read them only when `ctx.protocol_version >= "2026-07-28"`. This code treats an older call, or settings with a `"revision"` key that the server doesn't know, as declaring neither uploads nor downloads:

```python
FILES = "io.modelcontextprotocol/files"

meta = (ctx.protocol_version >= "2026-07-28" and ctx.meta) or {}
caps = meta.get("io.modelcontextprotocol/clientCapabilities") or {}
settings = (caps.get("extensions") or {}).get(FILES) or {}
declared = {} if "revision" in settings else settings
```